A math-homework helper has a side panel meant to show how Claude approaches a problem. Thinking events are streaming in, yet the panel stays blank.

What those events contain depends on the thinking `display` setting in the Claude Messages API. Streamed thinking arrives as `thinking_delta` deltas inside `content_block_delta` events. With `display: "omitted"`, each `thinking` block streams one or more of them, and all have an empty `thinking` string. With `display: "summarized"`, the `thinking` field carries a summary of the thinking:

```json
{
  "type": "content_block_delta",
  "index": 0,
  "delta": {
    "type": "thinking_delta",
    "thinking": "Let me solve this step by step..."
  }
}
```

The side panel needs `"summarized"`. On Claude Opus 5.6 and Claude Sonnet 5.6, summaries don't stream while Claude thinks; a block's summary, if it gets one, arrives after its thinking ends.